An engineer-turned-IP-manager at a filtration company suspects that a competitor's manufacturing method uses her company's patented process. She wants an orderly first comparison before calling litigators.

For a utility patent, the infringement-triage skill in the ip-legal plugin of Anthropic's claude-for-legal repository sets an order of work. Claude describes the accused product, process or method in technical detail and identifies the patent or patents at issue. It then builds a claim chart for each independent claim, mapping the claim element by element to the accused product.

Literal infringement comes first. The doctrine of equivalents (DOE) appears only as a flag, and so do indirect infringement (induced or contributory) and divided infringement. Her manager gets a structured list for attorney review rather than a verdict, because the skill is a triage and never concludes that infringement did or did not occur.